"Unlabelled: 40% of sessions," reads a logistics company's cost report, and the developer is about to email reminders to every dispatcher on that list. The report flags any Claude Code or Cowork session where the Compliance API returned this:

```json
"tags": {}
```

An empty object doesn't prove that someone forgot a label. On a local session (one running on a user's machine in a Claude Enterprise organization), `tags` reflects the latest retained Claude API call, and it is `{}` in cases such as these:

* The latest call carried no tags, or was made in a claude.ai project.
* The session's organization isn't eligible for tags.
* The session's organization uses a customer-managed encryption key.

The last two depend on the organization, so no reminder to a dispatcher would change them. Before sending anything, the developer should check eligibility and key setup for each affected organization.